# Choosing how to get Claude Code running

Claude Code can be used from a terminal or from inside the Claude Desktop app. The right starting point depends on what is already on your machine and on what has gone wrong so far.

**You have a paid Claude plan and want to skip installation.** Use Claude Desktop. Claude Code needs no separate install there: sign in to the app with your paid plan and open the "Code" tab. When a terminal install keeps failing, this is also the quickest way to get unblocked.

**You want the terminal and your Node is old.** Claude Code needs Node 18 or later. An older release produces a "Node version not supported" error or a silent crash on launch. Run `node -v` to see what you have. From there you can either upgrade with `nvm install --lts` or switch to the native installer, which ships with its own runtime and removes the Node version problem entirely:

```bash
curl -fsSL https://claude.ai/install.sh | bash
```

**You tried npm and got EACCES or "permission denied".** The usual causes are an install run with sudo or a global npm directory owned by root. Do not use sudo. The native installer above is one way out. If you prefer to stay with npm, change npm's prefix and then add that prefix's bin directory to your PATH:

```bash
npm config set prefix ~/.npm-global
```

| Situation | Route |
|---|---|
| Paid plan, no install wanted | Claude Desktop, "Code" tab |
| Node older than 18 | `nvm install --lts` or native installer |
| npm fails with EACCES | Native installer or new npm prefix |